`effort` lives inside an agent's `model` object in Claude Managed Agents (beta), and it sets the effort level. That placement has a consequence for per-session overrides. When a session overrides `model`, the whole object is replaced, and the agent's own `effort` does not follow into the session. To pick the level for that session, include it in the `model` object of the override:

```json
{"id": "claude-opus-5-6", "effort": "high"}
```